**A skill file inside a Terraform example**

The GitHub repository anthropics/terraform-provider-anthropic includes a set of example configurations, each complete enough to copy and run. One of them, `coding-agent`, lives in `examples/managed-agents/coding-agent` and creates a Claude Managed Agents agent together with MCP servers, a vault, a skill, a memory store and a custom tool. Running it takes an API key or profile for the target workspace.

The example contains a sample skill called `backend-conventions`, written as a `SKILL.md` file. The file opens with YAML frontmatter, the block between two `---` lines, which holds a name and a description:

```yaml
---
name: backend-conventions
description: House rules for the backend monorepo — apply them to every change and review.
---
```

The description states the scope of the skill. Its rules belong to the backend monorepo, and they cover reviewing work as well as making changes.

Below the frontmatter comes a short list of rules, and the first concerns the language:

```markdown
- TypeScript: strict mode, no default exports, zod at every trust boundary.
```

Three requirements share that line. The agent is told to write TypeScript in strict mode, to use no default exports, and to use zod at every trust boundary. Since the skill describes itself as applying to every change and review, these three points are meant both for code the agent writes and for code it reviews.